**Where employee, candidate and pay data come from**

Employee data, org structure and PTO balances become available by connecting an HRIS (human resources information system) such as Workday, BambooHR or Rippling. The candidate pipeline, interview schedules and offer tracking come with an ATS (applicant tracking system) such as Greenhouse, Lever or Ashby. For market benchmarks and comp band data, the Compensation category names Pave and Radford. These are example MCP integrations given in the README of Anthropic's HR Plugin, which points to `CONNECTORS.md` for every supported integration.